Restarting a crashed sweep should neither pay again for completed configurations nor accept partial ones. The existence of a results file does not prove completion, so the runner skips a cell only once that file holds the expected number of examples. The same file is the place to read tokens and cost, in preference to recalculating from price tables. To find the output, a `--save-to` or `--output-dir` flag is worth looking for first, with diffing a results directory as the fallback. This advice for CLI-based evals comes from the eval-audit-and-sweep skill's `references/sweep.md`.